**Keeping valuation numbers in one workbook**

So that all quantitative data stays together, valuation spreadsheets are built as new tabs inside the financial model that already exists. The additions cover discounted cash flow (DCF) calculations, sensitivity analysis, comparable company peer data, a valuation summary and, where applicable, precedent transactions. The workbook is `[Company]_Financial_Model_[Date].xlsx`, produced by Task 2 (Financial Modeling). The instruction to Claude, "Do NOT create a separate Excel file", is marked important in Task 3 of the initiating-coverage skill in the anthropics/financial-services repository.